`anthropic.environment.work` is an OpenTelemetry span emitted by the environment worker of a Managed Agents self-hosted sandbox, with one such span per work item. Beneath it, the worker groups a span for every tool it runs and every request it sends. This tracing exists in the environment worker of the Python, TypeScript, and Go Anthropic SDKs. Since a self-hosted sandbox executes the tools itself, the SDK is the origin of the tool spans, and the API is not.